Toolset validation in the MCP connector, a beta feature of the Claude Messages API, checks the link between Model Context Protocol (MCP) servers and MCPToolsets from both ends. An MCPToolset is the `mcp_toolset` object in `tools` that configures one server's tools. Looking from the toolset, its `mcp_server_name` has to match a server defined in `mcp_servers`. Looking from the server, every definition in `mcp_servers` has to be referenced by exactly one toolset, so neither zero references nor two references is valid.